**Q: Checking my reading of Zoom Phone's Groups APIs: group policy and group phone settings are separate scopes, correct?**

Yes. The partner-built Zoom plugin in anthropics/knowledge-work-plugins lists them under different resources in its granular OAuth scopes reference. Getting group policy details needs `phone:read:group_policy`, and updating group policy needs `phone:update:group_policy`. Getting group phone settings uses another resource and needs `phone:read:group_setting`, with "setting" in the singular. Each of the three takes an `:admin` or `:master` suffix, which gives names such as `phone:read:group_setting:master` and `phone:update:group_policy:admin`. Those three endpoints make up the Groups table for Zoom Phone, so policy appears there with a read and an update scope, and settings with a read scope.